**I want Claude to always answer me in British English, in every single chat. Should I put that in a custom skill?**

A skill is the wrong place for that. A custom skill (a folder with a `SKILL.md` file of instructions) loads only when the task Claude is working on matches the skill's description, so it won't be present in conversations that don't match. Anything you want Claude to follow in every conversation belongs in your personal preferences or in your project instructions instead. Save skills for particular recurring tasks, such as a report format or a review checklist, where loading on a match is exactly the behavior you want.